Next year's roadmap for a vulnerability-triage service has one empty slot: the quarter in which the team moves off Claude Mythos 5.1. The engineering lead has been guessing at a date from the gaps between past model launches.

Guessing is unnecessary, because Anthropic makes retirement commitments for Claude models and records them in the Claude Platform documentation. They appear on the "Model deprecations" page, https://platform.claude.com/docs/en/about-claude/model-deprecations, next to each model's lifecycle status.

For Claude Mythos 5.1, released September 1, 2026, retirement is set at "not sooner than September 1, 2027." That wording gives the earliest possible date and does not say that the model retires on that day. The lead can plan the migration around that floor and consult the deprecations page when the roadmap is revised. Claude Mythos 5.1 remains limited to organizations verified through Anthropic's verification programs, such as the Cyber Verification Program.